**Q: I saved my Anthropic API key with `dotnet user-secrets`, but I'm new to this and can't tell how my MCP client code gets hold of it. What goes at the top of `Program.cs`?**

Begin the C# Model Context Protocol (MCP) client with five `using` directives and a host builder that loads configuration:

```csharp
using Anthropic;
using Microsoft.Extensions.AI;
using Microsoft.Extensions.Configuration;
using Microsoft.Extensions.Hosting;
using ModelContextProtocol.Client;

var builder = Host.CreateApplicationBuilder(args);

builder.Configuration
    .AddEnvironmentVariables()
    .AddUserSecrets<Program>();
```

`AddEnvironmentVariables()` adds environment variables to the configuration, and `AddUserSecrets<Program>()` adds the project's user secrets. After these lines run, the console application reads the key with `builder.Configuration["ANTHROPIC_API_KEY"]`, which is the value that the client later assigns to `ApiKey` when it creates its `AnthropicClient`.